Sometimes the effort level is set and Claude's adaptive thinking, its per-request choice of how much to reason, is still off. If Claude overthinks, this wording asks it to cut back: "Thinking adds latency and should only be used when it will meaningfully improve answer quality, typically for problems that require multistep reasoning. When in doubt, respond directly." If it underthinks, use "This task involves multistep reasoning. Think carefully before responding." Place either one in the system prompt of the Claude API request, where it applies to all turns.